**Q: I'm adding a log line to our Claude Managed Agents service so teammates can click through to each run's trace. How is that URL put together?**

It needs two pieces: a workspace segment and the session ID. For an API key in the Default workspace, the Python version is:

```python
print(f"Trace: https://platform.claude.com/workspaces/default/agents/sessions/{session.id}")
```

`session` is the object returned by `client.beta.sessions.create`. The word `default` in the path is correct only when the key belongs to the Default workspace. For a key in any other workspace, put that workspace's ID in its place. If your service runs with keys from several workspaces, make the segment a variable:

```python
workspace = "default"  # or your workspace ID
print(f"Trace: https://platform.claude.com/workspaces/{workspace}/agents/sessions/{session.id}")
```